## What an in-app sign-in leaves on the computer

A developer who uses in-app Workforce Identity sign-in with Claude Code, under Enterprise Admin Console settings, leaves behind a Google Cloud access token and, when the identity provider issues one, its refresh token. The identity provider's ID token is never saved. This sign-in, like in-app Google and Entra ID sign-ins, goes in Claude Code's credential store. Macs split the storage: the credential store has just a key, and the tokens sit in an encrypted file that Claude Code removes once it has gone unused for 30 days. That file's folder, inside the configuration directory, is `.credentials.json.sealed`.